**Q: So my Claude Managed Agents session hit its spending cap mid-workflow. I only want to tell the agent to shut the runs down, which surely doesn't need more budget? I keep getting a 400.**

The budget has to change first, even for a stop request. While a session in Claude Managed Agents (beta) is `idle` with `budget_reached`, any `user.message` returns 400 until you raise or remove the budget. Stopping and continuing workflow runs both go through a `user.message` to the agent, so both are blocked. Raise or remove the budget, then send your request. If you raise it, the amount is in cents: "500" is $5.